Bus routes for a school-trip organizer are planned by one agent, and the developer wants a stronger model to check the plan before it is finalized. His first attempt was to put a model ID among the agent's listed helpers.

That list, `predefined_agents`, holds agents. In Claude Managed Agents (beta, header `managed-agents-2026-04-01`), escalating to a model uses an advisor: a model that the session consults for guidance while its agent keeps doing the work. The advisor is a separate setting in the `multiagent` block:

```json
{
  "multiagent": {
    "type": "multiagent_20261001",
    "advisor": { "type": "enabled", "model": "<model id>" }
  }
}
```

The primary thread, where the session's own agent runs, can then ask the advisor mid-turn, for instance to plan an approach or review the route. No other thread can consult it, and consultations are billed at the advisor model's rates. Advisor models and the `multiagent_20261001` type are not available on Amazon Bedrock.